**The Zoom plugin's seven-step Electron Meeting SDK sequence**

The Zoom plugin for Claude, a partner-built plugin in anthropics/knowledge-work-plugins, recommends this runtime sequence for Electron Meeting SDK integrations:

1. Initialize the SDK wrapper.
2. Authenticate with an SDK JWT.
3. Configure meeting parameters and settings controllers.
4. Join or start the meeting.
5. Bind meeting controllers and events.
6. Optionally add raw data and advanced modules.
7. Leave the meeting and release SDK resources cleanly.

Step 6 is the one marked optional.